`budget_tokens` is a token-budget setting for thinking on the Claude API. On older models its value must stay below `max_tokens`; a value equal to or above `max_tokens` returns a 400. Claude Opus 5.6, Claude Sonnet 5.6, Claude Opus 5.5, Claude Opus 5, Claude Fable 5/5.1/5.2, Claude Opus 4.8 and Claude Opus 4.7 reject `budget_tokens` with a 400. On those models, request adaptive thinking instead:

```json
{"thinking": {"type": "adaptive"}}
```